**Zoom Team Chat bot, zero webhooks arriving. No errors, just nothing. Cause?**

The cause given in the Team Chat webhook guide of the Zoom plugin (anthropics/knowledge-work-plugins) is a wrong endpoint URL. Its fix is to verify that the URL configured in Zoom Marketplace matches your server.

Zoom delivers webhooks as HTTP POST requests to the Bot Endpoint URL you set in Zoom Marketplace, so that address has to point at the server that is handling them. The guide's examples are `https://abc123.ngrok.io/webhook` for development and `https://yourdomain.com/webhook` for production. For local development with ngrok, the guide has you expose your server with `ngrok http 4000` and copy the HTTPS URL into Zoom Marketplace. Compare that address with the one you have saved.